**Directing a Java client to Claude on Amazon Bedrock**

To send messages to Claude on Amazon Bedrock from Java with credentials from the default AWS credential provider chain, build an `AnthropicOkHttpClient` with a Bedrock backend and call `client.messages().create(...)`. When the model is Claude Opus 4.6 or any other numbered 4.6 or lower, pin an SDK release from before the `2026-10-21` API default, since sending that version to them can return a 400 error. The backend comes from `BedrockBackend.fromEnv()`:

```java
import com.anthropic.bedrock.backends.BedrockBackend;
import com.anthropic.client.AnthropicClient;
import com.anthropic.client.okhttp.AnthropicOkHttpClient;
import com.anthropic.models.messages.Message;
import com.anthropic.models.messages.MessageCreateParams;

void main() {
    AnthropicClient client = AnthropicOkHttpClient.builder()
        .backend(BedrockBackend.fromEnv())
        .build();

    MessageCreateParams params = MessageCreateParams.builder()
        .model("global.anthropic.claude-opus-4-6-v1")
        .maxTokens(256)
        .addUserMessage("Hello, world")
        .build();

    Message message = client.messages().create(params);
    IO.println(message.content());
}
```